Extensions are additions to the Claude desktop app that let Claude work with apps such as Apple Notes or Messages on a Mac. They are added from Extensions in the desktop app. Extensions come on top of connectors, which link Claude to tools like email, docs, and a CRM and are available wherever Claude is used. With an extension in place, a request could be "Turn the action items from this thread into a new Apple note."